**Finding skills in subdirectories with Claude Code**

Working with files in a project's subdirectories began to trigger automatic skill discovery in Claude Code 2.1.6. Claude Code is Anthropic's agentic coding tool that runs in the terminal, and this release extended where it looks for skills during such work. The locations it discovers them from are nested `.claude/skills` directories.